The `k12-lesson-differentiation` skill, published by Anthropic in the anthropics/k12-teacher-skills repository, adapts an existing lesson into tiered versions. Its English language arts (ELA) reference lists defaults that Claude applies silently when the teacher has not specified them. The tiers default to below / at / above. The scope defaults to the full lesson, meaning all phases plus the exit ticket, a short check of student readiness. The text defaults to the same grade-level text across all tiers, and it is never substituted.